`metadata`, `stream` and `service_tier` are Claude API request fields that today fall outside the prefix compared by preserved thinking, the mechanism that verifies replayed `thinking` blocks against the conversation before them. Their values may vary across requests in one conversation without failing the prefix check. `cache_control` markers are similarly harmless: adding one, moving one or removing one at any location in the request has no effect on the check.